**Scheduled runs after a user is blocked**

No cutoff ends the cloud scheduled tasks of a user whose address a Claude Enterprise organization no longer allows. Whether they are Claude Code cloud scheduled tasks or live in Cowork or the unified Claude experience, schedules and GitHub events continue to start runs. The user is unable to open or edit them in the Claude apps while on an unlisted network. This is a known limit of the Claude Enterprise IP allowlist (beta).